**Manual Secret cleanup on clusters with a strict admission policy**

Some GKE clusters have an admission policy that blocks patches to Secrets. During the self-hosted Claude Managed Agents migration to the Agent Sandbox `v1beta1` API, such a cluster can't update the owner references on its Secrets, so `secrets,` is left out of that update loop (step 6). From then on, deleting any pre-migration sandbox has to be followed by a cleanup, because its session is unable to get a new sandbox while certain Secrets remain. The ones to delete carry the sandbox's name followed by `-nonce` as their prefix: `<sandbox-name>-nonce`.